A contractor is bidding to run a museum's visitor-question kiosks from January through September 2027. The museum asks whether the AI behind the kiosks could be withdrawn midway through the exhibition, and the contractor needs a date to put in the proposal.

The kiosks use Claude Fable 5.2 (`claude-fable-5-2`), and Claude Platform publishes lifecycle dates for it. The model was released on November 9, 2026, with the status Active (latest). Its retirement is set for not sooner than November 9, 2027, which falls after the exhibition closes. That date is the earliest possible retirement and not a scheduled shutdown, so the proposal should say "not sooner than November 9, 2027." A contract extension into 2028 would run past the period that this date covers.